An organization that runs Claude Tag in a self-hosted environment has no way to let Claude use a federated AWS role, gateway, authorization server, or Google Cloud identity there. The feature behind these connections, Federated agent access, requires an Anthropic-hosted environment. If Claude can't use a federated connection in a Slack channel, the type of environment is one condition to check.